**Q: I run long simulations on an HPC cluster and would like an agent to submit jobs, check on them and kill them over MCP. Which part of the community works on that?**

Two Model Context Protocol (MCP) groups are relevant. The Scientific Computing Interest Group has long-running computation in scope, meaning simulations, solver runs, and batch or HPC (high-performance computing) job submission. It examines how these map onto MCP's tasks architecture for asynchronous execution, progress and cancellation, which corresponds to your submit, check and kill steps. The second is the Tasks and Events Working Group, which the interest group names as a related group because Tasks are the foundation for long-running simulation and job-submission workflows in high-performance computing.